Getting teams to work consistently, and getting new members to expert-level results from day one, are two outcomes that Anthropic attaches to packaging a company's knowledge for Claude. What goes into the package is institutional knowledge, best practices and procedures. Anthropic's name for such packages is Agent Skills, its way of building specialized agents from files and folders.